Effort is the primary control on Claude Fable 5 for trading off intelligence, latency, and cost. For most tasks, `high` is the recommended default. The `xhigh` level is meant for the most capability-sensitive workloads, while `medium` and `low` suit routine work. A developer tuning a Claude Fable 5 integration should therefore treat effort as the main setting to adjust when the balance among those three factors needs to change.